Is setting the tracer provider on `Sdk::builder()` all that a code-built OpenTelemetry setup for Claude API tracing in PHP needs? It is not. OpenTelemetry for PHP registers no propagator when you assemble it in code, so a chain that only calls `setTracerProvider()` leaves one out. Setups for the Anthropic PHP SDK fill that gap with one more link in the chain, `->setPropagator(TraceContextPropagator::getInstance())`, using the class from the `OpenTelemetry\API\Trace\Propagation` namespace.

```php
use OpenTelemetry\API\Trace\Propagation\TraceContextPropagator;
use OpenTelemetry\SDK\Sdk;

Sdk::builder()
    ->setTracerProvider($tracerProvider)
    // No propagator is registered when OpenTelemetry for PHP is built in code.
    ->setPropagator(TraceContextPropagator::getInstance())
    ->buildAndRegisterGlobal();
```